**The Astravue App for Claude: an overview**

The Astravue App is listed in the Claude marketplace at claude.com/marketplace/plugins/astravue, where its one-line description reads "Manage projects, tasks, and team workload in one place". An "Add to Claude" link on the page lets a user add it.

Its central function is access to the user's Astravue workspace directly from Claude. Three kinds of work item are named for the basic operations: tasks, projects and spaces. A user can search for these, create them and update them from the conversation.

The listing then describes day-to-day project work that can be done without leaving the conversation. A user can track overdue work and review blockers and dependencies. Time can be logged, checklists and comments can be managed, and a live view of team workload is available.

Behind these activities sits a set of tools, the named operations that the app makes available in Claude. According to the listing, they span nine areas:

1. tasks
2. subtasks
3. dependencies
4. custom fields
5. statuses
6. tags
7. time tracking
8. saved filters
9. workspace members

The listing presents the app as an addition to an existing setup. In its words, the app "complements your Astravue workspace" and operates "alongside the workflows your team already uses."